Every request from a real-estate listing tool carries the agency's full style guide, pasted twice by accident, and asks the Claude API for a long property description of which agents keep only the first paragraph. Generation feels sluggish.

Both ends of this request are oversized. Claude responds faster when there are fewer tokens to process and fewer to generate, so the aim is to minimize tokens in the input prompt and in the expected output while still maintaining high performance. On the input side, the developer removes the duplicate guide. On the output side, the prompt asks for a single paragraph.

How far to go isn't known in advance. Finding the right balance among prompt clarity, output quality and token count might take some experimentation, so the developer should trim in steps and read the resulting descriptions after each one.